To locate a slash command of the form `/<plugin>:<skill>` in a Claude for Legal plugin, look in `skills/`, where each skill is one such command. Scheduled agents, if the plugin has any, are in `agents/`, and pre- and post-tool hooks, if any, are in `hooks/`. The template practice profile that `/<plugin>:cold-start-interview` fills in is `CLAUDE.md`. A `README.md` and `.claude-plugin/plugin.json` complete the directory. This layout is shared by every plugin directory in Anthropic's anthropics/claude-for-legal repository.